During a test of a Unity museum tour app with Zoom video, QA tester Kwame sees every visitor labelled "Guest". A developer had hard-coded the text. Kwame wants his bug report to say where the label should come from.

The Zoom Plugin, a partner-built Claude plugin in the anthropics/knowledge-work-plugins GitHub repository, lists the relevant setting in its Video SDK Unity reference. `VIDEO_SDK_USER_NAME` is the participant display name. It is marked "Runtime" rather than required, and the place to find it is given as "Game/app profile identity".

The name therefore comes from the profile that the person has in the game or app, not from Zoom Marketplace or the backend deployment config, which supply other variables in the same table. Kwame writes that the app should read each visitor's profile identity at runtime and use it as `VIDEO_SDK_USER_NAME`.